**Q: With several reviewers running, I'd expect a pile of nitpicks. My understanding is that review-pr in anthropics/claude-code-action screens the feedback twice before anything gets posted. Is that correct?**

Yes, the instructions set up two filters. The `review-pr` command in anthropics/claude-code-action has Claude review a pull request through five subagents, and its file `.claude/commands/review-pr.md` says: "Instruct each to only provide noteworthy feedback. Once they finish, review the feedback and post only the feedback that you also deem noteworthy."

The first filter sits with the subagents, which Claude tells to report only what is noteworthy. The second sits with Claude itself, which waits for the subagents to finish, reads what they returned, and is told to post an item only if it also judges that item noteworthy.